Kenji manages shared lab computers for a robotics course. He has two questions about each machine: which folder Claude Code takes its configuration from, and how long the saved sign-in can be expected to last before students are interrupted.

Both answers appear in the JSON printed by this Claude Code command:

```bash
claude auth status
```

The `configDirectory` field names the configuration directory that the CLI uses. This field requires Claude Code v2.1.268 or later.

The `loginExpiresAt` field, available from v2.1.318, gives a stored login's latest expected end date, or `null`. Any script that Kenji writes should handle a `null` value there, and the lab machines need v2.1.318 or later for him to see both fields.